Is showing users a live summary of Claude's reasoning compatible with zero data retention, known as ZDR? It is eligible, though not without conditions, since Covered Models are subject to restrictions. Whether the chosen model is a Covered Model is therefore part of the answer. The Claude Platform capability in question is streaming thinking summaries, which a streamed Messages request enables through `"display": "summarized"` inside its `thinking` field.